# Comparison: three RocketReach components that start from a known identifier

The RocketReach plugin, listed in the Claude marketplace, connects Claude Code and Cowork to the RocketReach MCP (Model Context Protocol) server through a one-click integration. Three of its components begin with something the user already knows, such as a name, a domain or an email address. They differ in what they accept and in what they give back.

| Component | Subject | Accepted input | Result |
|---|---|---|---|
| `enrich-company` | A company | Name, domain, LinkedIn URL or ticker symbol | A company profile |
| `enrich-person` | A person | Name, email, phone, LinkedIn URL, NPI number, or name plus employer | The person's profile and verified contact info |
| `verify-email` | An email address | An address the user already has | A deliverability result |

**Shared inputs.** A name or a LinkedIn URL works for both enrichment components. Domain and ticker symbol are listed for `enrich-company`, while phone, NPI number and the pairing of name with employer are listed for `enrich-person`.

**Different outputs.** The profile from `enrich-company` covers domain, employee size, location, revenue, industry and other firmographic data, meaning descriptive facts about a firm. The contact info from `enrich-person` consists of emails and phones.

**Two uses for an email address.** Given to `enrich-person`, an email serves as the key for looking up a person. Given to `verify-email`, the address itself is tested for deliverability: the format is confirmed, the domain is checked for whether it accepts mail, and the mailbox is probed on the receiving mail server. Possible results include valid, invalid and catchall.